The CA fingerprint comparison checks the new certificate authority (CA) when a Claude Enterprise MCP tunnel switches to a CA that setup added. Print the install's CA fingerprint, then have an Owner (Owner or Primary Owner) compare it with the CA that setup added. On a mismatch, revoke nothing and replace the CA that setup created. This holds on Helm and Docker Compose, and for research preview tunnels only on release 3.0.0 or later.